Getting from a sector name to a list of companies worth querying for funding rounds takes two rounds of validation around one expansion. Seed companies are drawn from domain knowledge with the help of `references/sector-seeds.md` and checked immediately through `get_info_from_identifiers`. Their rivals are then found with `get_competitors_from_identifiers`, and those additions pass through `get_info_from_identifiers` as well. This four-step sequence is how the S&P Global funding-digest skill builds each sector's company universe.